Where does the `skill_id` of a custom Agent Skill come from? It is returned when the Skill's folder is first uploaded to a Claude API workspace. With the Python SDK, upload the directory, read `id` from the result, and reuse it in the `container` of Messages API requests that include the code execution tool. The upload method is `client.skills.create`.

```python
from anthropic.lib import files_from_dir

client = anthropic.Anthropic()
dcf_skill = client.skills.create(files=files_from_dir("/path/to/dcf_skill"))

container = {
    "skills": [{"type": "custom", "skill_id": dcf_skill.id, "version": "latest"}]
}
```